# A token ledger for one request to an Agent Skill

An Agent Skill is a folder containing a `SKILL.md` file plus optional scripts and reference material. Claude works with that folder through a code execution environment that has a filesystem and bash. The context window is the space that holds the system prompt, the conversation and whatever Claude has read. This ledger records what enters it during one request to the Skill below.

```text
bigquery-skill/
  SKILL.md          (overview, points to reference files)
  reference/
    finance.md      (revenue metrics)
    sales.md        (pipeline data)
    product.md      (usage analytics)
```

| Moment | What enters context |
|---|---|
| Startup | The `name` and `description` from the YAML frontmatter of every Skill, placed in the system prompt |
| User asks about revenue | `SKILL.md`, read from the filesystem with bash Read tools |
| Claude finds the pointer to revenue metrics | `reference/finance.md` only, read through a bash call |
| End of the request | Still zero tokens from `sales.md` and `product.md` |

Loading material in stages like this is called progressive disclosure, and it is possible because a Skill's files live on a filesystem, where Claude can pick out exactly what a task requires.

The ledger has two consequences for authors. An unread file is free: reference files, data and documentation use no context tokens until Claude opens them, so complete API docs, long example sets and large datasets can ship inside the Skill without a penalty. The cost arrives when the file is read.

Scripts are cheaper still when they are run. If this Skill also bundled a utility script and Claude ran it through bash, the ledger would gain a row for the script's output alone, because its full source does not have to be loaded into context.